**Q: I figured the easiest design is for my MCP tool to return everything it has and let Claude pick out what matters. Any problem with that for a directory submission?**

Yes, that can be a problem. An MCP connector submitted to Anthropic's directory must keep its responses reasonably sized for the task. A clear violation is returning a full database dump when a summary was requested.

Size the output to what was asked for. If the call asks for a summary of last month's tickets, return the summary and not every ticket row you have stored. Response size is one of the functional quality criteria that Anthropic checks when looking at how your server behaves when called.